Only two values, `auto` and `none`, remain available for `tool_choice` once a Claude API request asks for a fixed thinking budget on a model such as Claude Opus 4.5. A request tuned with `temperature`, `top_p`, or `top_k` needs a second look as well, since those sampling parameters are limited for as long as thinking is on. The setting that brings these restrictions is extended thinking, the deprecated thinking type `"enabled"` that uses `budget_tokens`.